**Is the one-field caching option reserved for the newest Claude models?**

*We're still on Claude Sonnet 4.6 and Claude Haiku 4.5, and I assumed older models only accept markers on blocks.*

No such split exists. Every active Claude model supports both ways of enabling prompt caching, and Claude Sonnet 4.6 (`claude-sonnet-4-6`) and Claude Haiku 4.5 (`claude-haiku-4-5-20251001`) are among the supported models. The first way is automatic caching, a `cache_control` field at the top level of the request. The second is explicit breakpoints, where `cache_control` goes on individual content blocks.

The restriction that you might hit depends on the platform and not the model. Amazon Bedrock (`bedrock-runtime`) returns a 400 error for the top-level field, so requests sent there need explicit breakpoints.